**Our issuer URL isn't reachable from the internet. I assumed that rules out workload identity federation with the Claude API. Does it?**

It doesn't. Whether the issuer URL must be public depends on the `jwks` mode of the federation issuer, the setting for how Anthropic obtains signing keys. Public reachability over HTTPS is required when `jwks.type` is `discovery` and no `discovery_base` is set, because Anthropic then fetches the discovery document from the issuer URL.

In `explicit_url` mode (keys from a fixed JWKS URL) and `inline` mode (a static key set), the issuer URL is never fetched. It is only matched against the JWT's `iss` claim. Since omitting `jwks` in `POST /v1/organizations/federation_issuers` defaults to discovery, set the mode explicitly for an unreachable issuer URL.